A small press is translating a novel with AI help, and the editor suspects a second system critiquing each passage would improve the result. Is the extra loop justified? Anthropic's "Building Effective AI Agents" guide calls this an evaluator-optimizer workflow, in which one AI system generates and another gives feedback in repeated cycles. It recommends the workflow when clear evaluation criteria exist and iterative refinement provides demonstrable value through AI feedback loops. The guide says the pattern excels at content creation requiring nuance like literary translation, code generation with security requirements, professional communications where tone matters, and research tasks needing multi-step reasoning with validation. Her project is on that list. She still needs to state clear criteria and confirm that the revisions actually improve the passages.